**Briefing: where each profile answer goes in Legal Builder Hub**

The cold-start-interview skill of the Legal Builder Hub plugin, part of the anthropics/claude-for-legal repository, builds a practice profile from five questions: practice area, industry, team size, most frequent task and tooling comfort. Each answer feeds another part of the plugin.

**Practice area** is the primary key that maps a user to a starter pack of recommended skills. It feeds `/legal-builder-hub:related-skills-surfacer`, the command that suggests skills worth trying.

**Industry** can be tech, healthcare, finance or other. It narrows the starter pack and filters the results shown in `/legal-builder-hub:registry-browser`.

**Team size** is solo, a small team of 2-5, or a large legal department. It feeds the default mode in `allowlist.yaml`, the file that the installer checks before fetching a skill. Solo and small teams default to permissive, which flags unknown sources and asks before installing. Midsize, large, in-house and government users default to restrictive, which refuses unknown sources until they are added. The skill requires Claude to confirm the mode with the user and never to write permissive without explicit consent.

**Most frequent task** might be contract review, compliance, launch reviews, deal support or brief writing. Knowing it lets the surfacer nudge the user when the community has a skill for the work at hand.

**Tooling comfort** separates builders, who write their own skills, from tinkerers, who edit installed ones, and from just-make-it-work users, who want an out-of-the-box result. The raw registries and the `/legal-builder-hub:skills-qa` framework go to builders, and a curated, working pack goes to the just-make-it-work group.